**Q: I usually think of work on my commute. If I kick off a Claude Cowork task on my phone, do I have to email myself the results to keep going at my desk?**

No, you don't have to send yourself anything. Claude Cowork lets you start a task on one device and pick it up on another, and starting on a phone and finishing at a desk is exactly that pattern. It works because your conversations and files are saved to your Claude account. They're available in a browser, in Claude Desktop, and in the mobile app, so when you sit down at your computer, you open the same conversation and continue where you left off. Cowork is available on Pro, Max, Ultra, Team, and Enterprise plans.